An engineer writing waiting logic for the Anthropic SDK for Rust needs to pause, measure elapsed time and share some state between tasks. He reaches for the tools he uses in his own services, then checks REVIEW.md, the review instructions in Anthropic's anthropic-sdk-rust repository. Its rules for hand-written code report several async patterns as Important.

A future or stream that is not `Send`, the Rust marker for values that can move between threads, is one. A lock held across an `.await` is another, so he releases his lock before awaiting. The rule on time covers blocking work, `std::time::Instant` and `tokio::time`, and applies where the client's timer or `crate::time` serve. For his pause and his elapsed-time measurement, he looks to the client's timer and `crate::time` first.